GB300 GPUs are the hardware on which Claude runs in Microsoft Foundry, according to a statement quoted when Anthropic announced general availability there. The statement claimed that this lets more organizations run advanced, specialized AI agents at the performance, scale and security that production needs. It came from NVIDIA, which makes those GPUs and said that its own teams are helped by autonomous AI agents every day.